Sofia is hand-writing the line her SDK will print so that Claude Code suggests her plugin from an official marketplace, and she is unsure which fields it needs and whether quotes matter.

The line is the `<claude-code-hint />` tag, and it takes exactly three attributes, all of them required. `v` is the protocol version, and `1` is the only value supported. `type` is the kind of hint, and only `plugin` is supported. `value` identifies the plugin as `name@marketplace`. A complete tag looks like this:

```text
<claude-code-hint v="1" type="plugin" value="example-cli@claude-plugins-official" />
```

Double quotes around the values are optional. Sofia may leave a value unquoted, as long as it contains no whitespace.